**Reacting to file edits Claude didn't make with its edit tools**

*I thought Claude Code hooks only notice files changed through tool calls. Can one fire when a shell script, or some other program entirely, modifies my config file?*

The FileChanged event can. It runs whenever a watched file changes on disk, and Claude Code detects that with a filesystem watcher instead of examining tool calls. The origin of the change is therefore irrelevant: an `Edit` or `Write` tool call, a script Claude runs through `Bash`, and a process completely outside Claude Code all trigger the hook.

Reloading environment variables after a project configuration file changes is a common use. The file must be on the watch list, for example by naming it in the hook group's `matcher`, as in `".envrc|.env"`.